**Q: We're retiring the custom traces path on our `anthropic_telemetry_destination`. My understanding is that touching only that URL won't wipe our auth headers. True? And where do traces go afterwards?**

True: a change to `traces.endpoint_url` alone keeps the registered headers. That setting, in the Anthropic Terraform provider, is the full URL used when a collector takes traces on a path other than `/v1/traces`.

On an update, `null` removes it. The API then posts traces to the destination's main `endpoint_url` with `/v1/traces` appended, so a destination at `https://gateway.example.com` receives them at `https://gateway.example.com/v1/traces`. On create, `null` has the same effect as leaving the setting out.